"Will head office fold our workspace into everyone else's?" asks Tomás, who administers the Claude organization of an engineering subsidiary. He has tuned its IP allowlist and session length and doesn't want to lose them or see his projects mixed with another unit's.

His company is enrolling in Claude centralized management, a beta on Enterprise plans that gives the parent organization, meaning the company, its own console. Enrollment doesn't merge child organizations such as his. Each one remains separate behind a hard data boundary and keeps its own users, roles and projects. As a child organization admin, Tomás still controls users, roles, organization settings and organization-level security controls such as IP allowlisting and session duration. The limit on his role is the parent level: he can't see or change settings there, such as SSO enforcement, which parent owners and admins manage.